An engineering lead at an online cooking school has the Zoom plugin for Claude installed and is planning live classes in a React Native mobile app with a screen of the team's own design. The plugin holds many skills, and she wants to know which ones apply and in what sequence.

For this kind of project, the plugin's "React Native Video Sessions" use case gives a skill chain, an ordered list of the plugin's skills to work through, with two entries:

1. `video-sdk/react-native`
2. `zoom-oauth`

The React Native Video SDK skill comes first, and `zoom-oauth` comes second. This ordering belongs to the use case for custom mobile video session products, the one meant for iOS/Android apps built with `@zoom/react-native-videosdk` that need a custom UX instead of the Zoom Meeting UI.